A couple facing a language barrier wanted to communicate across it and to learn one another's languages, and one of them, building alone, made an app for this with Claude. That project was the topic of a talk on the Code w/ Claude 2026 Tokyo agenda, titled in full "Code for loved ones: Building customized software to bypass language barriers with my girlfriend."